# Checklist: require assignment for the Claude for M365 Bedrock role

Use this checklist when the Claude for M365 add-in connects through Amazon Bedrock direct and only certain people should be able to assume the Bedrock role. The limit is set in Microsoft Entra ID, because AWS has no condition key for group membership with an OIDC identity provider. Once the enterprise application named in the role's trust policy requires assignment, Entra ID issues its tokens only to assigned users.

**Before you start.** The setting covers every sign-in through the application, not only Bedrock. On Anthropic's Microsoft Entra application, that includes per-user configuration, a bootstrap endpoint and Claude for Outlook's mailbox features. Assign all of those users before turning it on. An unassigned Outlook user sees "Your admin needs to grant you access".

- [ ] **Open the application.** In the Microsoft Entra admin center, search Enterprise applications for the application ID in the trust policy. Anthropic's is `c2995f31-11e7-4882-b7a7-ef9def0a0266`, and it is listed only after consent.
- [ ] **Confirm admin consent.** Under Permissions, check that everything your users need is granted, including Microsoft Graph consent for Outlook. Users cannot consent for themselves once assignment is required.
- [ ] **Assign users.** Under Users and groups, add everyone who uses the add-in. Assigning a group requires Microsoft Entra ID P1 or P2, and members of nested groups are not included.
- [ ] **Require assignment.** Under Properties, set "Assignment required?" to Yes and save.

**What this leaves open.** If several team roles name the same application, every assigned user passes the trust policy of each one.